# Worked example: labeling a vault and reading it back

A team builds on the Claude API's Managed Agents beta, where agents get the credentials they use during sessions from a vault. The API represents a vault as a `BetaManagedAgentsVault` object. The team wants each vault labeled with its environment and owning group, so it fills in the optional `metadata` parameter of `POST /v1/vaults`:

```json
{
  "display_name": "Support agent vault",
  "metadata": {
    "environment": "production",
    "team": "support"
  }
}
```

**Checking the labels.** The map holds 2 pairs out of the 16 allowed, which leaves room for 14 more. The longest key, `environment`, has 11 characters against a limit of 64. The longest value, `production`, has 10 characters against a limit of 512. Every value is a string, as the parameter requires.

**Reading the result.** The returned object contains `display_name` and `metadata`, which hold the vault's name and its attached pairs. It contains five more fields: `type`, which is always `"vault"`; `id`, the unique vault ID; and the time fields `created_at`, `updated_at` and `archived_at`.

**Interpreting the times.** The team parses `created_at` and `updated_at` as RFC 3339 timestamps, which look like `2026-03-15T10:00:00Z`. The `archived_at` field needs a null check first. It is null for a vault that is not archived, which includes the vault just created, and it holds the date-time of archiving for a vault that has been archived.